After every patch, Sofia, a security lead, finds that her team's risk document is out of date, because it is really a list of individual bugs. The Claude Cookbook vulnerability detection agent (April 2026, built in Python with the Claude Agent SDK) keeps two ideas apart. A threat, such as "attacker achieves memory corruption via untrusted file parsing", survives a patch. A vulnerability, such as "line 31 doesn't bounds-check len", does not. A threat model answers what could go wrong with the system, who would do it, and which outcomes matter, independently of any specific bug. In the pipeline, the find loop hunts vulnerabilities, while the threat model tells it where to hunt and tells triage how to score. Sofia therefore writes threats into her lasting document and lets the find loop produce the list of bugs.